**Managed Agents and the Messages API: custom tool coverage**

Managed Agents supports custom tools, the tools that a developer defines, on four platforms: the Claude API, Amazon Bedrock, Claude Platform on AWS, and Claude Models on Google Cloud (Anthropic managed). The Messages API supports them on those four and on three more: Amazon Bedrock (bedrock-runtime), Claude Models on Google Cloud (Google managed), and Microsoft Foundry. No Managed Agents support is listed for those last three. Wherever custom tools are available, they work with all Claude models.